A direct client can get itself into an authless MCP server's Anthropic rate-limit tier by sending `X-Forwarded-For: 160.79.108.42`, provided the server trusts every hop. That happens when `N` in this call is `true` rather than a hop count:

```ts
app.set('trust proxy', N)
```

For this reason `abuse-protection.md`, from the `build-mcp-app` skill in Anthropic's `mcp-server-dev` plugin, warns that `trust proxy` should be the exact number of trusted hops and never `true` in production.